An organization that uses a customer-managed encryption key may find that certain Claude Tag API requests are refused with "this organization's compliance configuration does not let Claude Tag store anything new". The key accounts for refusals of some requests, whereas the other cause of that message, a restricted compliance configuration, shuts out all `POST` requests. Either way the status is `403`, the code is `compliance_configuration_restricted`, and the Anthropic account team knows which changes are allowed. The API is in beta for Claude Enterprise organizations only.